**I freed up disk space and the "Transcript writes are failing" line in Claude Code disappeared. So everything I typed during that stretch got saved?**

Not necessarily. The warning clears on its own at the next successful write to the transcript file, so its disappearance only shows that a write has succeeded again. Messages you sent while the warning was showing may still be missing when you resume the session later.

Older versions gave no notice at all. Before v2.1.217, Claude Code dropped the failing writes without any warning, and the first sign of trouble was a later `--resume` that lacked recent messages.